**Q: A customer emails me and has two PayPal payments on record. How does the ticket-deflector skill in Anthropic's small-business plugin decide which one the email is about?**

It leaves that decision to you. The skill tells Claude not to auto-pick the most recent transaction. Claude is to surface all matching transactions, ask which one the message concerns, and pause. The example in the skill's gotchas file lists the amount, date and status of each:

> *"Found 2 PayPal transactions for this customer: (1) USD 49.00 · 2026-03-14 · Completed · (2) USD 129.00 · 2026-04-01 · Completed. Which one is this about?"*

The instruction is then to wait for the owner to confirm before writing the draft reply.